An IT team builds an onboarding bot that invites new hires to the company's Anthropic organization, creates workspaces and prepares sign-in rules for new services. The bot authenticates through the company's identity provider.

It needs a Workload Identity Federation rule with `oauth_scope` set to `org:admin`. A federation rule governs the access token minted in exchange for the provider's JWT, and this scope gives full Admin API access, such as organization members, invites, workspaces and API keys, apart from a few requests. The rule must target a service account with `organization_role=admin`.

Two limits affect the bot's design. An `org:admin` access token can create or modify only rules scoped to `workspace:developer` or `workspace:inference`. It also cannot update an issuer that backs a rule with any other scope. A rule scoped to `workspace:manage_tunnels`, for example, is beyond what the bot can create.